Three volumes of a regional building code, 250 pages each, sit behind a home-renovation planner. Its developer wants to send all three to Claude in one call, along with photos of the user's kitchen, and assumes that each file is measured separately.

With PDF support on Claude Platform, the limits apply to the entire request payload, including any other content sent alongside the PDFs. A request can hold at most 600 pages, or 100 pages when the request's context window is under 1M tokens. The maximum request size is 128 MB on the first-party Claude API, and that figure varies by platform.

Together the volumes come to 750 pages, which is over the 600-page maximum, and the photos are part of the same payload. The developer should send only the relevant volume, or sections of 100 pages or fewer when the context window is under 1M tokens.